# What async tool repairs cost in prompt cache and thinking blocks

Some fixes for async tool errors in the Claude Messages API rewrite history that was already sent. Three kinds of edit affect the prompt cache differently.

**Rewriting async calls as ordinary calls.** An async call can have a running result (`status: "running"`) and late results that follow it. The conversion first ends every running call, by waiting for the final result or by ending the call yourself. One final result with the output that Claude should keep then replaces the call's first result, minus any text saying that the call is running. Late results are removed, emptied `user` messages are dropped, and a `user` message is added if Claude's response would otherwise come last. The cache is invalid from the first edited message on. When a fix names one call, only that call is converted.

**Removing the wait tool.** Some fixes also take the wait tool out of `tools`, which invalidates the cache from the start. Every `tool_addition` or `tool_removal` block that refers to the wait tool goes too, whereas past wait calls and their results need no edit.

**Renaming a custom `wait` tool.** When a `tool_addition` block defined a custom tool named `wait` and displaced the wait tool, the fix edits a `system` message: rename the tool in each defining block and earlier call, or remove the block if Claude never called the tool. If that message was already sent, the cache is invalid from there on. A reference to `wait` restores nothing before this edit, and a wait tool that `tool_removal` also withdrew must be added back.

All three edits can fail the prefix check when the conversation has thinking blocks. On a message thread, each requires replaying the conversation in a new create request.